# Questions and Answers: Where Things Live in the Zoom Video SDK for Web

**Where is this API documented for Claude?** The Zoom plugin, a partner-built Claude plugin in Anthropic's knowledge-work-plugins GitHub repository, includes an API reference for the Zoom Video SDK for Web in its video-sdk skill.

**How is the SDK organized?** The reference describes a hierarchy. The `ZoomVideo` module comes first, and below it is a singleton `VideoClient`. Beneath the client are a `Stream` for media operations and a set of feature clients such as chat and recording.

**Is there a separate client for host actions?** The host controls are methods on `VideoClient` itself. `makeHost(userId)` and `makeManager(userId)` assign roles, `revokeManager(userId)` removes a manager, and `removeUser(userId)` removes someone from the session. `changeName(name, userId?)` changes a display name, with the user ID optional. All of them return an `ExecutedResult`.

**Can any participant call `reclaimHost()` to become host?** No. The method takes no arguments, returns an `ExecutedResult`, and works for the original host only.

**How does code reach chat, recording or a whiteboard?** It calls a getter on the client: `getChatClient()`, `getRecordingClient()` or `getWhiteboardClient()`.

**Which other feature clients exist?** Transcription has `getLiveTranscriptionClient()`, and subsessions have `getSubsessionClient()`. Three getters have streaming-related names and return different types: `getLiveStreamClient()`, `getBroadcastStreamingClient()` and `getRealTimeMediaStreamsClient()`, the last being the RTMS client. Logging uses `getLoggerClient(options?)`.

**What does `getCommandClient()` return?** Its return type is `CommandChannel`, a name that does not end in "Client" as the other feature types do.